A one-page summary saved as a file in your own folder is the kind of outcome Claude can produce by itself in Claude Desktop version 4 or later, for those Claude for Government users who have folder access; some don't. Claude carries out the steps without further direction and, by default, checks with the user before using a different folder. It first needs permission to change files, which the user grants with Allow after adding the folder through Project or folder beneath the message box.